The dollars set aside for testing a crossword-clue generator on the Claude API will cover only part of the remaining grid: seven speed changes across four setups. The developer's instinct is to delete setups, since each one multiplies the bill.

A measured latency search, which weighs many changes on the project's eval, cuts in the other order. Changes go first. She keeps those with the largest measured effects, plus any that moved the second wait (a second timing held under a limit, alongside the wait being shortened).

Only if the budget still falls short does she remove configurations, meaning combinations of model, effort and thinking. Even then, two stay: the best candidate for the fastest result at no more than today's cost per task, and the best candidate for the fastest result within the cost limit.